Attaching to a job with `claude agents` requires an interactive session, and a non-interactive Claude Code run never starts one. That mismatch is why two flags exclude each other on the `claude` command line: `--print` (short form `-p`), which runs non-interactively, and `--bg`, which launches a background session meant for attaching later. A command carrying both would describe a background job with nothing for `claude agents` to connect to.